# Briefing: the settings history limit for Claude Code managed settings

**Background.** Organizations on the Claude platform can manage Claude Code settings through a beta organization API rooted at `/v1/organizations/claude_code/managed_settings`. It covers the managed settings mode, the RBAC Group order, each RBAC Group's settings and the default settings.

**The limit.** An organization has a settings history limit, which caps the stored versions of its settings documents. Reaching it produces the error `settings_history_limit_exceeded` with HTTP status 400. Neither the API nor claude.ai offers anything that lowers the count, so the organization must contact support.

**Effect on group and default settings.** A single group's settings are addressed by its identifier:

```http
GET  /v1/organizations/claude_code/managed_settings/rbac_groups/{rbac_group_id}
POST /v1/organizations/claude_code/managed_settings/rbac_groups/{rbac_group_id}
```

The `GET` request retrieves that RBAC Group's Claude Code managed settings, and the `POST` request creates or replaces them. At the history limit, creating group settings is refused, and so is deleting them. Creating or clearing the default settings is refused too.

**Effect on mode and order.** These two values are read and written through the configuration path:

```http
GET  /v1/organizations/claude_code/managed_settings/configuration
POST /v1/organizations/claude_code/managed_settings/configuration
```

With `GET`, an administrator sees the current mode and RBAC Group order. With `POST`, the administrator changes either one or both in a single atomic write. The history limit treats the two changes differently. Reordering is refused, while changing the mode still works, with one exception: a mode change that would copy the organization settings into a new default does not go through.